A legal operations manager installed several legal plugins for her team and expected suggestions for community-built tools to appear when tasks finished. Two weeks later, none has appeared, and she wants to know why.

The suggestions come from related-skills-surfacer, a skill in the legal-builder-hub plugin of Anthropic's claude-for-legal repository, and it runs in one of two ways. A user can invoke it directly, for example by asking "what else is out there for X?" It can also be wired into other plugins through a Stop hook. The hook pattern requires each sibling plugin to declare a Stop hook that calls the skill, and this is not wired by default. Until the plugins her team uses declare that hook, the skill has to be invoked directly:

```
/related-skills-surfacer
```